**`task_budget.remaining` has a value rule and a presence rule**

`task_budget.remaining` carries leftover tokens in a Claude API task budget, the advisory allowance for an agentic loop (beta, `task-budgets-2026-03-13`). After client-side compaction, meaning your code has replaced earlier messages, two separate rules apply. Its value changes only when the history is replaced, and it is never decremented request by request. Its presence is constant: each request includes the field, not just the request that performs the compaction.